The member monthly limit that accompanies a pooled group budget (beta, Claude Enterprise plans) is meant as a guard rail against unusually high use by one person. The pooled budget is one monthly amount shared by the group, not an equal share for each member. Setting the member monthly limit to the pooled budget divided by the number of members puts the group back on one-person limits, and the benefit of a shared budget is lost.